The logs for a translation agency's glossary agent tell a confusing story: the installer's identity token is accepted, and the very next call returns `403`. The developer starts rechecking issuer and audience values, which is the wrong direction.

With MCP tunnels on Claude Platform (research preview), the setup component exchanges an OIDC JWT through a federation rule and then calls the Tunnels API. When the exchange succeeds and the Tunnels API still answers `403`, the trouble is permission, from one of two sources:

- The federation rule's scope doesn't include `workspace:manage_tunnels`.
- The rule's service account isn't a member of the workspace the tunnel belongs to.

The developer sets the `workspace:manage_tunnels` scope on the rule and adds the service account to the tunnel's workspace, which covers both possibilities, and then runs setup again.